**Why compaction or clearing may pause for the rest of a request**

You might notice that a Claude API request stops compacting at its token threshold, or stops clearing tool results, before it finishes. One possible cause is a tool call that failed its schema or named a client tool absent from the request while strict tool use (`strict: true`, schema enforcement on tool inputs) was on. After such a call, compaction at a token threshold and tool result clearing might stay inactive until the following request.